People from another company can end up getting work done with an organization's connector credentials just by asking Claude in a shared channel. That happens under Claude Tag in a Slack Connect channel once Claude is turned on there: credentials in bundles attached straight to the channel, even earlier ones from before it was shared, and in bundles attached for Slack Connect channels serve everyone Claude answers. The precaution comes ahead of sharing: review the **Claude's access** table and take the channel out of unwanted bundles.